**`BetaManagedAgentsBedrockDeltaType` values for `event_deltas[]`**

`BetaManagedAgentsBedrockDeltaType` is the element type of the `event_deltas[]` array, a query parameter that requests streaming previews on the Stream Session Thread Events endpoint of Claude Managed Agents (beta) on Amazon Bedrock. Its two values are `agent.message` and `agent.thinking`. The parameter accepts one or more event types and may be repeated, and the connection gets previews only for the types it requested. This request asks for both:

```
GET /anthropic/v1/sessions/{session_id}/threads/{thread_id}/stream?event_deltas[]=agent.message&event_deltas[]=agent.thinking
```